# Glossary: terms for serving MCP tools from a self-hosted sandbox

These definitions apply to Claude Managed Agents, which is in beta.

**Custom tool.** A tool that your own code runs. The agent emits `agent.custom_tool_use` and waits for a matching `user.custom_tool_result`.

**MCP connector.** The feature that connects to MCP servers from Anthropic's side. Because of where the connection starts, a server must expose an HTTP endpoint that Anthropic can reach, directly or through an MCP tunnel.

**Wrapped MCP tool.** A tool from an MCP server that has been declared as a custom tool, with the sandbox worker as the MCP client. This is the route for a server that only your network can reach. The model calls it like any other custom tool. After the `agent.custom_tool_use` event, the worker passes the call to the server, provided the call is allowed, and posts the server's answer as the `user.custom_tool_result`.

**Client-side MCP helpers.** Anthropic SDK functions that turn a server's tools into the runnable tools a worker accepts: `async_mcp_tool()` in Python (imported from `anthropic.lib.tools.mcp`), `mcpTools()` in TypeScript and `mcp.NewBetaTools()` in Go. They depend on an MCP SDK installed beside the Anthropic SDK.

**MCP session.** The worker's link to the server, opened once at startup and held for the worker's whole life. In Python:

```python
async with (
    streamable_http_client(MCP_SERVER_URL) as (read, write, _),
    ClientSession(
        read, write, read_timeout_seconds=timedelta(seconds=60)
    ) as mcp_session,
    AsyncAnthropic(auth_token=environment_key) as client,
):
    await mcp_session.initialize()
```

**Read timeout.** The `read_timeout_seconds` value above. It makes a hung tool call return as an error result instead of stalling.